**Posting Claude Code review findings to GitHub or GitLab**

Findings from a Claude Code bug review can be published on the pull request or merge request itself. A GitLab merge request receives them gathered into one note, while a GitHub pull request receives them as inline comments. Claude does the posting during the review. To request it, add the `--comment` flag when you run `/code-review`:

```text
/code-review --comment
```